**Kicking off a weekly agent run on Bedrock**

A report that an agent should produce every Monday needs something to start its session at the right time. Claude Managed Agents on Amazon Bedrock, a beta that AWS operates, can't do this with scheduled deployments, because that feature is missing there. The timing comes from a separate AWS service that works with Claude Managed Agents and can start sessions on a schedule, namely Amazon EventBridge Scheduler.